**Choosing a starting model that `/model` can still override**

Sometimes new Claude Code sessions should begin on a particular model while the user keeps the final say, so that a choice made with `/model` wins and survives a restart. The `ANTHROPIC_MODEL` environment variable does not work like that. Version 2.1.236 of Claude Code introduced a separate environment variable for this purpose, called `ANTHROPIC_DEFAULT_MODEL`.